**Harvey on Claude Opus 4.7**

Harvey, in a statement on Anthropic's Claude for legal teams page, said that Claude Opus 4.7 scored 90.9% on Harvey's BigLaw Bench, the highest result of any Claude model. The company also said that the Harvey for Claude Connector brings its legal intelligence directly into Claude. Harvey called legal one of the most compelling industries for AI transformation and said it was excited to deepen its partnership with Anthropic.